An engineer at a freight company logs everything his agent reads from an MCP (Model Context Protocol) server. His logger, written for the Claude TypeScript Agent SDK, assumes that a read produces one string, and it keeps writing `undefined`.

The read goes through the tool named `ReadMcpResourceTool`, which returns the contents of the requested MCP resource as an object holding an array:

```typescript
type ReadMcpResourceOutput = {
  contents: Array<{
    uri: string;
    mimeType?: string;
    text?: string;
    blobSavedTo?: string;
  }>;
  error?: string;
};

function logRead(out: ReadMcpResourceOutput) {
  if (out.error) console.error(out.error);
  for (const item of out.contents) {
    console.log(item.uri, item.text ?? item.blobSavedTo);
  }
}
```

Only `uri` is required on each item in `contents`. The fields `mimeType`, `text` and `blobSavedTo` are optional, so `text` can be missing. The top-level `error` string is optional too, and his logger should check it on each read.